A repeated workflow in Claude Code often depends on facts that a shell can supply, such as the result of `git status`. Having the model go and fetch such facts costs additional model calls. You can avoid those calls by computing the information ahead of time within the slash command itself. The feature that allows this is inline Bash, which slash commands can include.